**A partner company sent us Claude Fable 5.2 transcripts, thinking blocks included, so we can continue those chats with our own credentials. The blocks are untouched, so the reasoning should carry over, yes?**

Not unless your account is linked to theirs. Leaving the blocks unedited isn't enough, because the account that generated them matters too. The Claude API drops Claude Fable 5.2 thinking blocks that another account produced, so a replay through an unrelated account loses that earlier reasoning.

To keep it, replay each stored conversation through the account that produced it, or through an account linked to that one. Claude Mythos 5.2 follows the same rule for its thinking blocks. If you hold transcripts from several accounts, route each one according to where it originated.